Next month's trustee meeting includes an agenda item on AI, and executive director Kwame wants to hand out something polished enough for a boardroom. So far his river conservation nonprofit has a page of bullet points.

Claude can produce that document as a Word file. In Claude Academy's "Generate an AI policy" example, Claude creates a policy with an executive summary and six sections: Governance Framework, Data Privacy & Protection, Appropriate Use Cases, Staff Guidelines, Ethical Standards and Implementation Plans. Appendices hold templates and forms. The formatting uses a professional color palette and a clear hierarchy suitable for board presentation.

To get a comparable result, Kwame describes his organization, uploads its existing policies, lists the sections he wants, and asks for a comprehensive, board-ready Word document. Legal counsel should review it for his jurisdiction before the board adopts it.